A startup founder is forecasting what 10,000 agent runs will cost and assumes the top model is required for a perfect score. On the Claude API, the number to look for is the cheapest pairing of model and `effort` (the setting that scales thinking and tool-use tokens) that still passes the eval.

In the Claude Cookbook cost optimization guide (August 9, 2026), a ten-claim adjudication eval had a quality bar of 10/10. Among the single-model configurations in its ladder, the cheapest to hold that bar was Sonnet at medium effort: $0.0500 and $0.0494 per task, or $500 and $494 per 10,000 tasks. The baseline, Opus at high effort, cost $0.1498 and $0.1512 per task, or $1,498 and $1,512 per 10,000. Sonnet at low effort fell to 9/10 and 8/10. The founder's forecast needs the same sweep run on the startup's own tasks.